A developer inherits an invoice-processing service written in autumn 2024. It attaches beta headers, the request headers that opt into pre-release features, to calls that cache prompts, read PDFs and submit overnight jobs. She wants to know whether those features still need the opt-in.

They do not. On December 17, 2024, five Claude API features became available without a beta header:

- the Models API, for querying available models
- the Message Batches API, for asynchronous bulk processing
- the Token counting API, for counting tokens before sending
- prompt caching, for reusing prompt content
- PDF support, for analyzing PDF documents

She can call any of these five without a beta header. Headers that the service sends for other features need a separate check, since the December 17 change covered this list.